Two conditions stop a domain in a Claude parent organization from taking a second identity provider: any organization under the parent using just-in-time (JIT) provisioning, and Microsoft Login being on for that domain. All organizations therefore need to be on SCIM directory sync or invite-only provisioning first. To switch off Microsoft Login, or to talk about keeping JIT, contact your account team. These checks come before setting up split domains, the beta feature on Enterprise plans and Claude Platform for parent organizations enrolled in centralized management.